**Q: DXC Assure's layers: how many, and what are they?**

Assure, DXC Technology's orchestration platform for insurance, has four layers, and Claude runs in each of them. Document intelligence reads and structures the documents that come in. Workflow orchestration moves decisions to the right people. Smart apps are purpose-built agents that each handle a single job. The fourth layer is compliance, which DXC built for an industry spanning more than 200 countries and territories. Anthropic's case study on DXC lists the layers in that order and says governance runs by default across the platform, with every action logged, traceable and replayable for regulators.